# Five mistaken assumptions about async tools on the Claude API

With async tools, an application on a supporting model replies to a slow custom tool call with a running result (`"status": "running"`) and later sends the output as a late result, a `tool_result` block with the same `tool_use_id`. These beliefs lead to broken loops.

**"Two `user` messages in a row keep two results apart."** The API merges consecutive `user` messages, so they don't. Only a response from Claude separates two results for one call. A result that turns up during an in-flight request is held for the message after that request's response.

**"A late result can hold anything that a first result can."** The `content` rules match those of any `tool_result` block with one exception: running and late results can't include `tool_reference` blocks. Those go in one final result, sent as the call's first result after the tool has finished.

**"A finished tool can be removed from `tools`."** Its definition has to appear in every later request of the conversation, including after the call has ended. Leaving it out produces a 400 error. Mid-conversation tool changes are the route for stopping further calls to the tool.

**"A matching job ID makes the output trustworthy."** A late result remains tool output however accurately it echoes the ID, and it needs handling as untrusted content.

**"After `end_turn`, the application just waits until output comes."** When Claude ends its turn with calls running, the application should pick its own limit on the wait. The limit should exceed the time that the slowest tool takes, and the application ends the calls when it passes.